Claude routing code does not have to go looking for tickets on a schedule. The support ticket system can start it instead, by sending a webhook event to your routing service, and the service follows up by classifying the intent and routing the ticket. Zendesk is one example of a ticket system that could play this triggering role. Letting the ticket system set off your code is the push-based approach, which is more web-scalable but involves exposing a public endpoint.